`artifact-style.md`, the shared style file of Anthropic's small-business plugin, requires every artifact (an HTML page produced by a skill) to work in both light and dark themes. It prescribes a three-part structure for the tokens, the CSS variables that components read their colors from. A bare `:root` holds the light values. A `prefers-color-scheme` media query is guarded by `:not([data-theme="light"])`. Finally, `:root[data-theme="dark"]` repeats the same values as that media query. With all three in place, an explicit toggle wins in either direction.